**For a quick sanity test after upgrading the Zoom Meeting SDK React Native wrapper, I believe the recommended run is init, confirm it initialized, join or start, then clean up. Have I got the order right?**

You have. The upgrade checklist in the Zoom plugin, a partner-built Claude plugin in Anthropic's knowledge-work-plugins repository, calls for re-running smoke tests (quick checks that the basic path works) in this sequence:

```
init -> isInitialized -> join/start -> cleanup
```

This is step four of five. It comes after comparing `src/native/ZoomSDK.ts`, `RNZoomSDKModule.java`, and `RNZoomSDK.m` between versions, and before re-validating the Android and iOS setup requirements.